Two cancellations look alike but differ in timing. In the first, a user closes a session while a slow tool runs, and the application only updates its saved `messages`, making no call to the Claude Messages API. The update applies the next time that conversation is sent. In the second, the user drops one job and keeps chatting, so the update travels in the next request. In both, the update is the `failed` result of async tools, the feature for answering slow calls as `running`. A last response with an unanswered server tool or MCP connector call needs separate handling.